The discovery component of the Realize Plugin for Claude is a lookup tool. It retrieves Realize targeting metadata, audiences, publishers, conversion rules, time zones and CTA types. The plugin's listing on claude.com says to use it when the user asks "what X is available" or when the user needs an opaque ID, meaning an identifier whose value has to be looked up.